Two game studios under one parent company each have their own organization on the Claude API. A shared quest-writing tool saves conversations in one database and resumes them through whichever studio's access is handy. After the move from Claude Opus 5 to Claude Opus 5.6, some resumed sessions lose the reasoning from earlier turns.

Claude Opus 5.6's thinking blocks, which hold that reasoning, work only in the account that produced them or in a linked account. On the Claude API, an account means an organization. When a block is sent through any other account, the API drops it.

The developer should record which organization created each conversation and replay it through that same one. If sessions really must move between the company's own organizations, the route is to ask the account team about linking them.